**`container_upload` has no `source` object**

A `container_upload` block consists of `type` and `file_id`, side by side at the top level. Its job in a Claude Messages API request is to pass a file stored with the Files API to the code execution tool. This layout differs from `document` and `image` blocks, which nest the file ID inside a `source` object, so code that builds all three block types has to handle this one separately.

```json
{
  "type": "container_upload",
  "file_id": "file_011CNha8iCJcU1wXNR6q4V8w"
}
```